**Where's the `enabled` flag for agent identity? I've searched the self-hosted Claude Managed Agents settings and can't find a master toggle.**

There isn't one. Agent identity, the feature in which the server issues signed agent tokens, turns on as soon as any of its settings is present. That includes minor-looking ones such as `agent_identity.jwks_uri` and `agent_identity.token_lifetime`. The `agent_identity.actor.enabled` setting isn't a master switch either, since it only governs two claims in the token.

Once the feature is on, the server needs two things. The first is `agent_identity.issuer`, the `https://` URL that tokens carry as their `iss` claim. The second is exactly one place for the signing key: `key_file`, `key_secret`, or `kms_key`. To keep the feature off, set none of these settings.